The `review` IAM role in Enterprise Frontier Safeguards (beta) customer-owned storage on Amazon S3 lets Anthropic write, read, and list Safety Cases under `review-cases/`. It writes summaries under `review-summaries/` and Safety Notices under `review-notices/`, and it reads and lists your team's responses under `review-responses/`. Cases, summaries, and Safety Notices can be permanently deleted through it. The role can't read a Transcript, and it can't write, change, or delete a response. It holds `kms:GenerateDataKey` and `kms:Decrypt` on the bucket's KMS key.